**Two recommendations disagree and neither has your numbers**

General guidance may favor one way of speeding up a Claude API application while a specific method favors another. Neither can promise a figure, because network conditions, the hour, traffic load, the workload and the model all shift the timing. Advance expectations say which way a lever moves the wait and not how far. The tie-breaker is the eval: run the change on the application's own workload and let that result decide.